The operations manager at an advisory firm hears that Claude can now reach custodians, portfolio platforms and planning software. Her first question is about everything else the office runs on: email and documents, the sales CRM, e-signatures, file storage and outside research. Were those tools covered too?

Several such tools already had connectors, the links that let Claude access an outside system. When Anthropic released Claude for Financial Advisors, its new connectors for the CRM, custodian, portfolio reporting, financial planning, estate and meeting capture tools that advisors use joined connectors already available in Claude. Anthropic named Microsoft 365, Salesforce, DocuSign, Box, S&P Global and Morningstar among those existing connectors, and said there were more.

For her inventory, that means the advisor-specific connectors are additions to an existing set, and those six names were available in Claude before the new ones arrived.